Omar, a site reliability engineer, raised the reasoning level with `/effort` while his Claude Code session was attached to a remote worker. The next session started without his change, although the same command had stuck when he used it locally on his workstation.

Nothing is broken. `/effort` applies only to the current session in three places: a session attached to a remote worker, a `-p` run, and the Agent SDK. In an interactive session on your own machine it normally saves the level for the active model under `modelSettings`, though some interactive picks are session-only as well.

Omar doesn't have to guess, because the message that `/effort` prints tells him whether the level was saved or limited to that session. For a lasting default across every model, he can add `effortLevel` to project, local, or managed settings.